A container restart, a scale-down and a move to another node have the same effect on a hosted Claude agent running with default storage: its local state does not survive. The affected state falls into three groups, namely working-directory artifacts, `CLAUDE.md` memory files and session transcripts. In a Claude Agent SDK deployment, each of these lives on the container's filesystem by default.